# Worked Example: An iOS Wrapper Through the Seven Zoom Virtual Agent Steps

Suppose a developer is building an iOS app that wraps a Zoom Virtual Agent chat. She follows the seven-step lifecycle in the virtual-agent skill of the Zoom plugin, a Claude plugin for Zoom integrations in the anthropics/knowledge-work-plugins repository.

Her first task is to provision the bot flow and the campaign/entry configuration. Second, she embeds the snippet for the Zoom Campaign SDK (`zcc-sdk.js`) and provides its runtime config. Third, her app waits for readiness and then registers event callbacks. Step four starts or shows the engagement, and step five has the app react to the events that follow.

Step six is the one written for her situation. Because her app is a mobile wrapper, it forwards bridge events, which the skill lists as `support_handoff`, exit and URL commands. These belong with the native bridge, the optional Android/iOS layer in the skill's architecture.

At step seven she ends the session with `endChat` and detaches the event handlers registered in step three. Both actions make up the final step, so calling `endChat` alone leaves it half done.

While working, she opens one of Zoom's official sample repositories and meets the names `virtual-assistant` and `liveSDK`. The skill anticipates this in its version drift notes: Zoom's documentation now says "Virtual Agent," but the official samples still hold the older naming, which can mislead both search and code mapping. She reads those names as older vocabulary and uses "Virtual Agent" when she turns to the documentation.